Transferable skills for students, and for faculty a thinking partner able to hold the thread of a long research conversation: these are the two results Anthropic attributes to one way of working with Claude. The approach is to pose questions that help people reach answers on their own, which Anthropic's higher education page compares to what a good tutor does. It is called Claude's learning mode.